**Q: I already have a `validate.py` script bundled with my Agent Skill. How do I word the instructions so the agent re-runs it after fixing errors?**

Write the steps as a validation loop, in which the agent works, validates, fixes and repeats until the check passes. An editing workflow can be worded like this:

```markdown
## Editing workflow

1. Make your edits
2. Run validation: `python scripts/validate.py output/`
3. If validation fails:
   - Review the error message
   - Fix the issues
   - Run validation again
4. Only proceed when validation passes
```

Step 2 gives the exact command. Step 3 handles failure and ends by sending the agent back to the validator, which is the re-run you want. Step 4 is the gate: the agent is told not to go further until the validation passes.